Claude's Admin API is open to Claude Console organizations and to Claude Enterprise organizations. Organizations on the claude.ai Team plan are excluded, though a company that also has a Claude Console organization can use the Admin API with that one. An individual Claude Console account can't create an Admin API key. It first has to set up an organization on the Organization settings page of the Claude Console, at `platform.claude.com/settings/organization`.